A freight broker's oldest scheduling program has only a graphical interface, so a developer built an agent on Amazon Bedrock that operates the screen and enters pickup times. It runs on Claude Opus 5.5 with the `computer_20251124` tool. When the developer tries Claude Opus 5.6, the very first request comes back with a 400 error.

Computer use is the feature that lets Claude operate a computer in this way, and the two models differ in what they accept. Claude Opus 5.5 accepts `computer_20251124` on Amazon Bedrock, while Claude Opus 5.6 returns a 400 error for that tool. Claude Opus 5.6 needs the `computer_toolset_20260801` toolset.

The migration has two parts. The developer moves from the `computer_20251124` tool to the `computer_toolset_20260801` toolset, and also updates the agent loop, the code that carries out the model's actions and returns the results.